**I assumed setting `HTTPS_PROXY` pushes the Claude apps gateway's IdP calls through the proxy too. Wrong?**

Wrong by default. With `HTTPS_PROXY` set, discovery, JWKS, token, and userinfo requests to the identity provider (IdP) still go direct. The route depends on your settings:

- With `oidc.use_proxy: true` (v2.1.227 or later), the gateway sends `CONNECT` through the proxy to the IP address it checked.
- With `CLAUDE_GATEWAY_IDP_CONNECT_BY_HOSTNAME=1` added (v2.1.331 or later), it sends `CONNECT` to the hostname.
- With proxy-only egress active (v2.1.277 or later), it hands the IdP hostname to the proxy, unless `oidc.use_proxy: false` keeps an internal IdP direct.

In both hostname cases the gateway doesn't check the resolved address, so the proxy must refuse loopback, `0.0.0.0`, link-local, and cloud metadata destinations.